**Dragonboat plugin for Claude: what does it do for delivery?**

The plugin's marketplace listing names four things under delivery. First, it lets coding agents build with context. Second, it tracks progress. Third, it closes the loop on documentation. Fourth, it automates three kinds of output: release notes, enablement and launch plans. The delivery area thus reaches from the build itself, where coding agents get context, to the material that accompanies a release. These are the listing's claims, and they belong to its broader description of product, engineering and go-to-market teams working with live data from Dragonboat and the tools synced into it.